**Q: What's going on with `<<'YAML'` after `ant messages create`? Found it in a teammate's script and I can't tell where the schema goes.**

It's a shell heredoc: everything up to the closing `YAML` line is fed to the `ant` CLI as the Claude Messages API request body, written in YAML. A structured outputs schema, which Claude's response follows, sits in that body under `output_config.format.schema`.

```bash
ant messages create <<'YAML'
model: claude-opus-5-6
max_tokens: 1024
messages:
  - role: user
    content: John Smith wants a demo next Tuesday. Extract the details.
output_config:
  format:
    type: json_schema
    schema:
      type: object
      properties:
        name: {type: string}
        demo_requested: {type: boolean}
      required: [name, demo_requested]
      additionalProperties: false
YAML
```

Each field is one entry under `properties`, such as `demo_requested: {type: boolean}`. The resulting JSON arrives in the response's text content block.